Having access is not the same as having delegated a task, chatting is not the same as completing work, and time saved does not show that the work matters. An organization tests these three distinctions by asking whether people use the product, how deeply they use it, and whether it pays off, and it expects better answers each week. Those questions define the success metrics of a Claude Cowork rollout.